# Decision guide: which worker to use when self-hosted Managed Agents sessions need memory stores

A self-hosted Managed Agents environment executes tools on your infrastructure through a worker. If you start one container per session, its entrypoint can be the CLI command `ant beta:worker run` or the SDK call `EnvironmentWorker(...).handle_item()`. Answer these questions in order.

**Will any session attach a memory store?** If none will, both entrypoints are valid. If some will, use the `handle_item()` route and continue.

**Which platform are you on?** Memory stores for self-hosted sessions are unavailable on Claude Platform on AWS and on Claude Models on Google Cloud (Anthropic managed). No choice of worker changes that.

**Which language is the worker written in?**

| Worker | Mounts memory stores when self-hosted |
|---|---|
| Python SDK (`handle_item()`) | Yes |
| TypeScript SDK (`handleItem()`) | Yes |
| Go SDK (`HandleItem()`) | Yes |
| `ant` CLI worker | No |
| C#, Java, PHP, Ruby, Rust SDKs | No |

The worker matters because it does the materializing. In a cloud environment, Anthropic mounts the store as a live FUSE filesystem. In a self-hosted one, the SDK worker (`EnvironmentWorker` or its handle-item method) downloads a working copy and keeps it in sync.

**Does session creation have to change?** It does not. A self-hosted session declares its stores just as a cloud session does, at creation time:

```python
resources=[{"type": "memory_store", "memory_store_id": ..., "access": ...}]
```

**How many stores does one session need?** The ceiling is 8 per session, so a design that calls for more has to be narrowed before the session is created.